Amara picked the model she wanted checking Claude's commands, yet nothing suggests it is being used. She has reread her settings file for typos three times and is about to file a bug with her IT group.

She set `CLAUDE_CODE_AUTO_MODE_MODEL`, which chooses the classifier model that reviews actions in Claude Code's auto mode (v2.1.302 or later). The first two causes to check are expected and need no fix:

- `/status` shows **Auto mode server** as **Enabled**. The server checks her actions through server-side review. For actions that the server skips, she should go on to the later causes.
- The debug log reports an Anthropic-configured classifier model. That model checks her actions.

If neither explains it, the remaining causes, in order, are a model policy exclusion, a model Claude Code doesn't accept as classifier, and a provider that can't serve the model.